**`'read_timeout'` for streamed responses in the Claude API PHP SDK**

`'read_timeout'` is a Guzzle client setting that limits a stall in the middle of a stream. It is needed alongside the ordinary timeout because, on `createStream()` in the Claude API PHP SDK, that timeout covers only the wait for the response to start. An error raised by `'read_timeout'` originates in the HTTP client rather than in the SDK.

```php
use GuzzleHttp\Client as GuzzleClient;

$http = new GuzzleClient([
    'timeout' => 5.0,
    'stream' => true,
    'read_timeout' => 10.0,
]);
// pass as 'streamingTransporter' => $http in requestOptions: on createStream()
```